**Test plan for a TypeScript client built on the Managed Agents reference loop**

Scope: a Claude Managed Agents client (`client.beta.sessions` in `@anthropic-ai/sdk`) that answers custom tool calls with Anthropic's reference loop. The developer supplies `callTool`, which runs a tool, and `approvedByUser`, which asks for approval.

1. **Finished session.** Start the loop on a session whose last turn is over. Expected: it reads the history and ends at once. Then send a `user.message` first and start the loop again. Expected: it handles the new turn. This confirms why the message must go out before the loop begins.

2. **Kill during a tool run.** Terminate the process while `callTool` is working, then restart it. Expected: the loop recovers each call's state from the session's events and runs the interrupted tool again. Check that the second run leaves no duplicate side effect.

3. **Failing sends.** Make `events.send` return 429 or 500, then recover. Expected: the loop retries until the event goes through, where the basic streaming loop would have stopped. A 401 or 403 should be thrown instead of retried.

4. **Abort.** Both developer functions receive an `AbortSignal` as a third argument, which the basic loop does not pass. Abort it and confirm that each stops. A stub for the test:

```typescript
import { setTimeout as sleep } from "node:timers/promises";

async function callTool(name: string, input: unknown, signal: AbortSignal) {
  await sleep(10_000, undefined, { signal });
  return `${name} finished`;
}
```